UpdateResource and UpdateEnvironment in the Claude Managed Agents beta both use the `POST` method, sent to the path of the individual item being changed.

```
POST /v1/sessions/{session_id}/resources/{resource_id}
POST /v1/environments/{environment_id}
```

The first line updates a resource attached to a session. The second updates an environment, unless it has been archived, which makes it read-only.